`get_scale_factor(width, height)`, written in Python, picks the smallest of three candidates so that a Claude API computer use screenshot meets the limits of models earlier than Claude Opus 4.7: 1,568 px on the long edge and 1.15 MP.

```python
import math

def get_scale_factor(width, height):
    return min(
        1.0,
        1568 / max(width, height),
        math.sqrt(1_150_000 / (width * height)),
    )
```

The `1.0` candidate rules out upscaling, so a 1024x768 screen is left as is. Screen dimensions are multiplied by the result at capture time, and Claude's `x` and `y` are divided by it before a click. Claude Opus 4.7 and later are sized to a visual-token limit instead.